**Q: I'm sure the scan flagged my skill by mistake. I re-uploaded it three times and it's still blocked. Should I keep trying?**

Repeating the upload won't help. Skill and plugin scanning on Claude Enterprise plans caches its results, and uploading the same skill without changes returns the same outcome. If you believe the block is a mistake, edit the skill and then upload it again. The edit needs to address what was actually flagged, so start with the banner on the blocked skill, which states the specific reason. The edited version is then scanned.